**Q: My MCP server is up at `http://localhost:3000/mcp`. How do I tell Claude Code about it?**

Register it with `claude mcp add`, passing the HTTP transport, a name of your choosing and the URL. The pattern for a locally running Streamable HTTP server is `claude mcp add --transport http <name> <url>`. To call it `quickstart`:

```bash
claude mcp add --transport http quickstart http://localhost:3000/mcp
```

Claude Code, Anthropic's command-line coding tool, reports where it stored the entry:

```text
Added HTTP MCP server quickstart with URL: http://localhost:3000/mcp to local config
```

Run the command from your project folder. By default the entry is saved for the current project folder, and Claude Code sees the server only when you run from there.